Devon teaches an evening programming course and lets students use Claude Code for their projects. A student who is skeptical of AI companies asked him where Anthropic explains its approach to safety in its own words. Devon had already shared the Anthropic Trust Center link at https://trust.anthropic.com and wondered whether there was anywhere else worth sending the class.

There is a second resource. Anthropic's Transparency Hub sits alongside the Trust Center as a place for more information on trust and safety, and it lives at:

```
https://www.anthropic.com/transparency
```

Devon added both addresses to the course handout, so a student with questions about trust and safety around Claude Code has the two sites Anthropic names for that purpose.